Two administrators, or two scripts, can end up modifying the same OpenTelemetry telemetry destination in a Claude API organization at overlapping times. If one request alters the destination while the other's update is still in progress, that running update gets an error response. Client code should handle it by reading the destination afresh and then sending the update once more. The response that signals this situation has HTTP status 409 and the error type `conflict_error`.